The booking system at an escape room chain expects two headers, a token and a venue code. After the developer refreshed only the token, Claude's calls began arriving without the venue code.

The Claude Tag API, in beta and offered only to Claude Enterprise organizations, treats `auth` on a `bearer` or `basic` credential as one unit. Sending it in `POST /credentials/{credential_id}` replaces the whole object, so the omitted header was dropped. For `bearer`, which adds HTTP headers to Claude's requests, the secret to send is `headers` with every header and its value:

```json
{
  "auth": {
    "type": "bearer",
    "headers": [
      {"name": "Authorization", "value": "Bearer NEW_TOKEN"},
      {"name": "X-Venue-Code", "value": "VENUE_CODE"}
    ]
  }
}
```

A `basic` credential, which uses HTTP Basic authentication, needs both `username` and `password`, even when only one has changed.